**Seeing which shell commands ran during a session**

Kenji looks after build tooling. His logs show that Claude Code used tools in a failed migration session, but not which commands it ran.

Claude Code's OpenTelemetry export logs tool parameters when `OTEL_LOG_TOOL_DETAILS=1` is set; it is disabled by default. Tool events and span attributes then include Bash commands, MCP server and tool names, skill names, user-authored workflow names and tool input.

```bash
export CLAUDE_CODE_ENABLE_TELEMETRY=1
export OTEL_LOGS_EXPORTER=otlp
export OTEL_LOG_TOOL_DETAILS=1
```

The variable does not govern every MCP name, so Kenji may have seen some before enabling it. Certain span attributes, such as `tool_name`, carry MCP server and tool names whatever the setting. In sessions that Claude Desktop owns, `tool_decision` and `tool_result` events still include `mcp_server_name` and `mcp_tool_name` for Claude Desktop's in-process servers.